A row showing $960.00 at list prices and $864.00 after discounts raises the question of which number a department should pay. The discounted one is correct for that purpose. It is taken before any credits and might not match the invoice. Neither figure includes seat-covered usage on a seat-based Enterprise plan. In the Usage and Cost Analytics API's beta cost report by claude.ai project and project tag for Claude Enterprise, the discounted figure is `amount` and the list-price figure is `list_amount`.